Code without tests can call for a Claude Code plugin agent in two situations. A user may ask for tests on a specific function, module or feature, and the answer is a comprehensive test suite. Or the assistant may have just written new code with no tests alongside it, and tests should be generated before the work is called finished. The plugin-dev agent triggering guide labels these "Explicit test request" and "Proactive coverage after new code" in its test generation agent template, whose frontmatter reads:

```yaml
description: Use this agent when you need to generate tests for code that lacks them. Typical triggers include the user explicitly asking for tests for a function or module, and the assistant proactively generating tests after writing new code that has no test coverage. See "When to invoke" in the agent body.
```